After a theater's stage manager authorizes the rehearsal-planning agent against a lighting-inventory MCP server through OAuth, the app shows a green check mark without verifying anything. The developer wants the mark to rest on an actual check of that one login.

Claude Managed Agents (beta) provides McpOauthValidate, an operation that validates an MCP OAuth credential. A credential is a single secret stored in a vault, so the call identifies its target with two IDs, the vault's and the credential's:

```http
POST /v1/vaults/{vault_id}/credentials/{credential_id}/mcp_oauth_validate
anthropic-beta: managed-agents-2026-04-01
anthropic-version: 2026-10-21
Authorization: Bearer <key>
```

The method is `POST`, and each call covers one credential. Its subject is the MCP OAuth kind; the other kinds that a vault stores are static bearer tokens and `environment_variable` credentials.